**Is EFS HIPAA-eligible?**

No. Enterprise Frontier Safeguards (EFS), a beta feature on Claude Platform, is not a HIPAA-eligible service, and a Business Associate Agreement (BAA) does not cover it. Never send protected health information (PHI) to a workspace that uses EFS.

The restriction also decides who can get in. On Claude Platform, accepting the EFS terms grants access only to organizations that don't process PHI. Holding a BAA with Anthropic makes no difference to that rule: an organization that processes PHI doesn't gain EFS access by accepting the terms, whether or not a BAA is in place.